**Q:** We want to launch on Claude Platform OAuth next quarter. I assumed the interface was frozen like any generally available API. Is it?

**A:** It isn't. Claude Platform OAuth is a Beta Service, which means prerelease software. During the beta, Anthropic can change its endpoints, its parameters and its behavior, and Anthropic warns that it might not be suitable for production use. Weigh that warning before you commit a launch to it.

On the legal side, it's provided under your agreement with Anthropic, such as the [Commercial Terms of Service](https://www.anthropic.com/legal/commercial-terms), together with the [Service Specific Terms](https://www.anthropic.com/legal/service-specific-terms). Read both when you decide whether to ship on it.